Listing an organization's API keys, looking one up, updating one, turning a disabled key back on, turning a key off until it is enabled again, and turning a key off for good are six separate operations in the Claude API. Each has its own endpoint, named List, Retrieve, Update, Enable, Disable and Revoke in that order. All six sit beneath one base path, `/v1/organizations/api_keys`, and together they make up the beta organization API keys resource.